**Q: Checking my memory: the type-aware ESLint example in the riv2025-long-horizon-coding-agent-demo frontend template points the parser at two tsconfig files, not one. Correct?**

Correct. In the React + TypeScript + Vite template README of Anthropic's archived anthropics/riv2025-long-horizon-coding-agent-demo repository, `languageOptions.parserOptions.project` lists both `./tsconfig.node.json` and `./tsconfig.app.json`, and `tsconfigRootDir` is set to `import.meta.dirname`. The configuration is exported with `export default tseslint.config([...])`, ignores the `dist` directory through `globalIgnores(['dist'])`, and matches TypeScript files with `files: ['**/*.{ts,tsx}']`.

```js
export default tseslint.config([
  globalIgnores(['dist']),
  {
    files: ['**/*.{ts,tsx}'],
    extends: [
      ...tseslint.configs.recommendedTypeChecked,
    ],
    languageOptions: {
      parserOptions: {
        project: ['./tsconfig.node.json', './tsconfig.app.json'],
        tsconfigRootDir: import.meta.dirname,
      },
    },
  },
])
```

The README recommends this type-aware setup for production applications.